`LanguageModelSession` is Apple's session type, and an app drives Claude with it through the beta Swift package Claude for Foundation Models:

```swift
let response = try await session.respond(to: prompt)
print(response.content)
```

A session used this way cannot be given stop sequences. They are a Messages API feature, and Apple's Foundation Models provider protocol has no representation for them. The package surfaces only what the protocol can express, which leaves stop sequences unavailable.